# Decision Guide: What Business-Pulse Calls Out Individually

The business-pulse skill in Anthropic's Small Business plugin rates a business green, yellow or red in a report called the pulse. Several of its default rules respond to a single item rather than to a trend or ratio. These questions cover them.

**Is an invoice more than 30 days past due?** The pulse names that invoice explicitly. It is not just added to a count.

**Did a transaction fail?** One failure over 200 is yellow. One failure over 1,000 is red, and so are 3 or more failures in the week. The amounts are read in the currency the business invoices in.

**Has a deal gone quiet?** A deal with no activity for 7 or more days is flagged as stale. The skill's thresholds file notes that the owner may prefer 14 days.

**Is an open deal past its close date?** That is a slipped deal, and it is always flagged.

**Did an escalation or complaint arrive in mail or Slack?** It is surfaced in the Watch List section, which has no numeric thresholds. Severity is contextual, so the skill brings the item forward and lets the owner decide.

**Does a risk name a specific customer, a dollar amount and a deadline within 7 days?** When all three are present, the overall pulse rolls up to red regardless of section colors. Without such a risk, the overall status is simply the worst section status, so one red section makes the whole pulse red, and a pulse whose worst section is yellow stays yellow.